**Q: What does `$.ui.ask` do in a Claude Code mod if the user types something, dismisses the question, or there's no user at all?**

If the user types an answer instead of picking a label, `$.ui.ask` resolves to the typed text. It rejects when the user dismisses the question, and in a `claude -p` run, where there is nobody to ask.

A `tool.call` hook handles all three by defaulting to refusal and proceeding only on an exact match:

```javascript
let answer = 'Refuse'
try {
  answer = await $.ui.ask('Run this command? ' + e.command, ['Run it', 'Refuse'])
} catch {}
if (answer !== 'Run it') {
  return { deny: 'The user declined this command. Ask before trying a different approach.' }
}
return next(e)
```

A rejection leaves `answer` at `Refuse`. Typed text refuses the command unless it equals `Run it`.